**On Claude Fable 5.2, should a docs-answering agent go past `high` effort by default?**

*Single-question agent on Claude Managed Agents. I want fewer wrong answers without adding reviewers.*

Not by default. On Claude Fable 5.2 and Claude Mythos 5.2, go above `high` only where you have measured a gain. Effort is one of three recommended accuracy levers for a one-question-at-a-time agent in Claude Managed Agents (beta):

1. Give the agent the documents and tools that it needs.
2. Tell it in its `system` prompt to check its own work before it replies.
3. Raise effort above the model's default, set on the agent's model as `model: {"id": ..., "effort": ...}`.

All three act within the agent's own answer and need no extra checking pass.